To avoid per-agent paperwork, the identity admin at a wholesale coffee roaster writes one rule: any agent from the company's self-hosted Claude Managed Agents deployment may call the pricing MCP server. Only one pricing agent exists today, so the rule looks harmless.

With workload authorization grants (WAG, in beta), the server trades a signed, short-lived grant for an OAuth token per agent, and the authorization server sets the limits. A rule that is wider than one agent admits other agents. By default, any caller with a role on the Managed Agents server can create agents and vaults, the stores that hold credentials, and so choose the scope that gets requested.

The admin should have the authorization server allow the ID of the pricing agent, plus each subagent that calls the MCP server, for that MCP server and scope.